After testing on the Claude API with Claude Sonnet 5.6, a bicycle rental chain plans to move its agent to Amazon Bedrock. The agent updates prices in a legacy point-of-sale desktop program with mouse and keyboard, using the computer toolset in the TypeScript SDK.

The move requires another model. For the beta browser and computer use SDK toolsets, Bedrock lists the Claude API's 14 models minus four: Claude Sonnet 5.6, Claude Opus 5.6, Claude Mythos 5.2 and Claude Fable 5.2.

Ten models remain on Bedrock through the Messages API:

- Claude Haiku 5.5
- Claude Sonnet 5 and 5.5
- Claude Opus 4.8, 5 and 5.5
- Claude Mythos 5 and 5.1
- Claude Fable 5 and 5.1

If the chain wants to stay with a Sonnet model, it should retest with Claude Sonnet 5.5 or Claude Sonnet 5 before migrating.